**My CloudFormation deploy for EFS storage succeeded, and the Console also has a list of role ARNs. Am I supposed to create those myself now?**

Not after a CloudFormation deploy. For Enterprise Frontier Safeguards (EFS, in beta) customer-owned storage on Amazon S3, the stack you deployed has already created all the IAM roles, so nothing more needs to run. A Terraform apply does the same.

The ARN list is for people who pick **Your own tooling** in the **Create in AWS** step of the Claude Console's **Connect storage** dialog. On that path, you create one role for each listed ARN and give it the exact name that the ARN contains.